# Code review: a project settings change and a hook script for Claude Code

A pull request adds this block to the project's Claude Code settings:

```json
{
  "env": {
    "CLAUDE_CODE_MESSAGING_SOCKET": "/tmp/team-inbox.sock",
    "CLAUDE_CODE_OAUTH_TOKEN": "paste-new-token-here",
    "CLAUDE_CODE_MCP_TOOL_IDLE_TIMEOUT": "0"
  }
}
```

It also adds a line to a hook script:

```bash
echo "$CLAUDE_CODE_MESSAGING_TOKEN" >> hook.log
```

**Socket path: remove it.** Settings `env` blocks can't set `CLAUDE_CODE_MESSAGING_SOCKET`. From v2.1.224, Claude Code exports it to hooks and Bash commands in sessions that bind an inbox socket, the path other sessions on the machine deliver messages to. Each session exports its own socket, never a parent's, and incoming messages face that session's inbound controls. When messaging is on at startup, the socket is bound before any hook runs, so the hook can read the variable.

**Logged token: remove it.** `CLAUDE_CODE_MESSAGING_TOKEN` (v2.1.228 or later) is exported in those same sessions so a script can send it when posting to the socket. Settings can't set this one either. If the log has been shared, revoke the token.

**OAuth token: wrong place.** Project and local settings are ignored for `CLAUDE_CODE_OAUTH_TOKEN`, the claude.ai access token. The pull request aims to swap an expired token mid-session, but Claude Code holds the token it was given for the whole session unless someone runs `/login`. Generate a replacement with `claude setup-token` and restart.

**Idle timeout: too broad.** The value `0` disables the check that aborts calls to silent MCP servers, and only one server is slow. A `timeout` of 1000 or more on that server in `.mcp.json` raises its idle window to at least that value.